During outages, an on-call assistant reads a long incident log. The team wants Claude to answer status checks lightly and dig deeper on root-cause questions, without paying to reprocess the log at each shift.

The control is effort, set with `output_config.effort` on the Claude Messages API. With prompt caching, changing that value can invalidate cached message blocks, and on some models the tools and system caches as well. Two cases leave the cache alone. Setting effort explicitly to the model's default is equivalent to omitting it, so adding or dropping that default value invalidates nothing. On models that support per-message effort, an effort change carried in a `role: "system"` message inside `messages` leaves the cached prefix intact.

The assistant should use that per-message route where its model supports it. On other models, holding one effort value for the whole incident avoids the risk.